**Q: One MCP server's tool calls drag on far too long in Claude Code. Can I cap just that server and leave the others alone?**

Yes. Add a `timeout` field to that server's configuration entry. The value is in milliseconds and must be at least 1000. For a ten-minute cap, the field looks like this:

```json
"timeout": 600000
```

This limit covers the whole tool call. A server that keeps reporting progress doesn't extend it. The per-server `timeout` also overrides `MCP_TOOL_TIMEOUT`, the environment variable that sets the tool call limit across servers, so the server's own value wins when both are present.